**Comparing the tool groups of the Yardi Deal Manager plugin for Claude**

The Yardi Deal Manager plugin for Claude lists 14 tools. Every name begins with the prefix `dm_`, followed by a word that marks the tool's subject. Sorting by that word gives six groups of unequal size.

| Group | Name begins with | Tools |
|---|---|---|
| Deals | `dm_deals_` | 6 |
| Reports | `dm_reports_` | 3 |
| Proposals | `dm_proposals_` | 2 |
| Tenants | `dm_tenant_` | 1 |
| Pending tasks | `dm_pendingtask_` | 1 |
| Object details | `dm_object_` | 1 |

Deals form the largest group, with six of the 14 tools:

```
dm_deals_get_active_deals
dm_deals_get_deal_activities
dm_deals_get_deal_economics
dm_deals_get_deal_id
dm_deals_get_deal_information
dm_deals_get_deal_stage_history
```

The reporting group is half that size. Two of its three names contain the word "leasing," and two contain the word "activity":

```
dm_reports_get_activity_report
dm_reports_get_leasing_activity_report
dm_reports_get_leasing_expiry_report
```

Proposals have a pair of tools, one named for proposals and one named for a proposal comparison:

```
dm_proposals_get_proposals
dm_proposals_get_proposal_comparison
```

Each of the remaining three groups holds a single tool. Tenants have `dm_tenant_get_tenants`, pending tasks have `dm_pendingtask_get_pending_tasks`, and object details have `dm_object_get_object_detail`.

The group words differ in form. The words `deals`, `proposals` and `reports` are plural, while `tenant`, `pendingtask` and `object` are singular, and `pendingtask` is written with no underscore inside it. In all 14 names, the word that follows the group is `get`.